**I assume the sector-overview skill only looks at rivalry among a sector's existing companies. Does it leave outsiders out?**

It does not leave them out. The competitive dynamics analysis in the sector-overview skill, from the market-researcher plugin in Anthropic's anthropics/financial-services repository, explicitly includes disruption risk from new entrants or adjacent players. That is one of three questions the skill works through. Another is how companies compete, with price, product, service and distribution given as the dimensions. The remaining one is who is gaining or losing share, and the skill asks for the reason as well. This analysis sits in the competitive landscape step, after the company profiles.